Anthropic's Zero Trust for AI agents guide divides baseline establishment, the work of defining normal agent behavior, into three capability tiers. At Foundation, the guide's entry tier, expected behavior patterns are defined manually. Enterprise, the tier it says most organizations should aim for, calls for automated baseline learning from normal operations. Advanced, the baseline for high-risk deployments or stringent regulatory requirements, calls for continuous baseline refinement with drift detection. Each tier builds on the one before it.